**The `assistant` message in a multiple-choice request: remove it for newer models**

The `assistant` message `The answer is (`, placed last in `messages`, is a prefill that makes Claude write the answer's letter first. Only Claude 4.5 and earlier models accept it. For any other model, delete it so the question stands last:

```python
messages=[
    {
        "role": "user",
        "content": "What is Latin for ant? (A) Apoidea, (B) Rhopalocera, (C) Formicidae",
    },
]
```

The system prompt (the Messages API `system` field) then asks for only the answer's letter, and `max_tokens` must cover the whole response. Read the letter from the response's `text` block, and don't join it to the former prefill.